An outdated mobile app can block spoken conversations with Claude, and the error is not always the same: CarPlay or a very old app version may display something other than the prompt to update. The fix is to get the newer version and then retry. On an app managed by an organization, the IT team is the one to ask for the update. The underlying requirement is that voice mode needs a recent version of Claude for iOS or Claude for Android.